Installing Claude Code from a PowerShell prompt on Windows takes one line:

```powershell
irm https://claude.ai/install.ps1 | iex
```

Windows also has a longer install command that downloads `install.cmd`, runs it and deletes it, with `&&` between the three steps, but that one is meant for CMD. A person who pastes the CMD version into PowerShell has picked the installer for a different shell, and the sign of that mix-up is the error `The token '&&' is not a valid statement separator`. Running the `irm` line above resolves it.